pdfplumber, pdf-lib, qpdf and pdfjs-dist are four of the tools whose licenses are recorded in the PDF skill's REFERENCE.md, found in the research-agent demo of the anthropics/claude-agent-sdk-demos repository. According to that file, pdfplumber and the JavaScript library pdf-lib are under the MIT License. It places the command-line tool qpdf and pdfjs-dist under the Apache License.